**Q: What's the difference between `manual` and `auto_accept` in Claude for M365 telemetry? How do I spot a declined edit?**

Both are values of `tool.accept_decision` on the `agent.tool_execution` span that your custom OpenTelemetry collector receives.

`manual` means the add-in required the user's approval before the tool ran. If the user declined, or pressed Stop before answering, the span carries `tool.success` `false` and `tool.error_type` `user_rejected`.

`auto_accept` means the add-in required no approval when the tool started. It is the value for most tools that only read, for most built-in edit tools in "Accept all edits" or "Skip all permissions" mode, and for a connector tool after the user chose to always allow that connector's tools. Some `auto_accept` tools, such as `update_instructions`, can still ask during the run.